To put an agent in Linear that people can assign or @mention, a developer can start from an example in which a Claude Managed Agent does the work behind the scenes. The agent is installed through Linear OAuth, using `actor=app`. Anthropic's claude-quickstarts repository, a collection of starter projects for the Claude API, lists this example as Managed Agents: Linear.